**Q: If Claude's Code Review flags something on my pull request, I can just comment @claude and have it handled with no other setup, right?**

Not without setup. Commenting @claude on a finding closes the loop only if you've already set up and configured GitHub Actions. The other option is to fix the finding manually and push. Code Review itself, which Delba de Oliveira's July 22, 2026 article on Claude Code verification loops described as a research preview, is a managed multi-agent service. It runs an automated review pass on pull requests (PRs) in the repos where you enable it.